Matching ship manifests against census entries is slow, and a genealogy site's developer notices that Claude packs the whole comparison into one Python cell that never finishes. The site uses `code_execution_20260120` with programmatic tool calling, where code in Claude's sandbox calls the request's other tools. Each Python cell in that mode has a 90-second wall-clock limit. Switching the Claude API's code execution tool to `code_execution_20260521` helps, because its tool description tells Claude about the limit so that Claude can budget long-running cells. In the Python SDK:

```python
tools=[{"type": "code_execution_20260521", "name": "code_execution"}]
```

The runtime is the same in both versions, so the switch does not extend the 90 seconds. It brings nothing on Claude Haiku 4.5, which lacks programmatic tool calling and treats both types like `code_execution_20250825`.